**The Enterprise Admin Console connection and developer credentials**

The organization's connection, set on the **Connection** page of the Enterprise Admin Console, tells Claude Code in the terminal which provider or gateway receives model requests. While a terminal uses that connection, the developer's own Claude login or API key doesn't go to the gateway. This holds only as long as the connection is in use. A session that can't use it relies on the provider and credentials set on the computer.